# How to turn on a customer-managed encryption key for the US region

This procedure uses the Claude API's beta Update Google-Managed Data Controls endpoint to enable the customer-managed encryption key control, called `cmek`, on a user profile used with Claude on Google Cloud's Agent Platform.

**1. Gather two IDs.** You need the user profile's ID (`uprof_...`), which goes in the URL path, and an External Key ID (`ekey_...`), which goes in the body.

**2. Send the request with curl.**

```bash
curl https://api.anthropic.com/v1/user_profiles/$USER_PROFILE_ID/providers/google/data_controls \
    -H 'Content-Type: application/json' \
    -H 'anthropic-version: 2026-10-21' \
    -H 'anthropic-beta: user-profiles-2026-09-04,google-managed-data-controls-2026-09-01' \
    -H "Authorization: Bearer $ANTHROPIC_API_KEY" \
    -d '{
          "cmek": {
            "type": "enabled",
            "external_key_ids": {
              "us": "ekey_01SDCCSbTxrXDpWc1phhtcfK"
            }
          }
        }'
```

The `anthropic-beta` header names two betas, separated by a comma. The endpoint also accepts an optional `anthropic-workspace-id` header, which this call omits.

**3. Change keys later with the same type.** `"type": "enabled"` does two jobs: it switches the control on, and it edits the keys once the control is on. The optional `external_key_ids` map is keyed by region code, such as `us` or `eu`. Putting an `ekey_...` ID under a region sets that region's key, putting `null` there removes the key, and leaving the region out preserves whatever key it has.

**4. Respect the minimum.** At least one region must have a key for as long as the control is on.

**5. Turn it off only when you mean to clear everything.** The body `{"cmek": {"type": "disabled"}}` switches the control off and also removes the key of every region.